**We changed only the model string, from Opus 4.7 to Claude Opus 5, and now thinking blocks show up in our Go responses. We never asked for them. Did someone else touch the config?**

Probably nobody did, because the meaning of an unset field differs between the models. On Opus 4.7 and Opus 4.8, leaving `Thinking` out of `anthropic.MessageNewParams` meant no thinking. Claude Opus 5 has thinking on by default, so the identical Anthropic Go SDK request now runs adaptive thinking and its `anthropic.ThinkingBlock` items precede the text.

To restore the earlier behavior, disable it explicitly:

```go
Thinking: anthropic.ThinkingConfigParamUnion{OfDisabled: &anthropic.ThinkingConfigDisabledParam{}},
```

Claude Opus 5 takes this at effort `high` or lower; `xhigh` or `max` gives a 400.